# Audit finding: a federation rule admitted more workloads than planned

**Background.** In this example, a team uses Workload Identity Federation (WIF) so that one deployment job can exchange its identity provider's JWT for an Anthropic access token. The rule's `match` block held only a `condition`, which is a Common Expression Language (CEL) expression that must evaluate to `true`:

```text
claims.sub.startsWith("repo:acme-corp/")
```

**Finding.** The expression's one variable, `claims`, holds the full decoded JWT claim set. This test reads only the start of `sub`, so it is `true` for every subject beginning with `repo:acme-corp/`, whatever the `ref` claim says. CEL conditions are security boundaries, and an expression that accepts more inputs than intended grants broader access than intended. Static matchers are preferred when they can state the constraint.

**Remediation.** The job's tokens have `sub` equal to `repo:acme-corp/deployer`, a top-level string claim `ref`, and `deployer-exchange` among their audiences. The new block uses no CEL:

```json
{
  "subject_prefix": "repo:acme-corp/deployer",
  "audience": "deployer-exchange",
  "claims": { "ref": "refs/heads/main" }
}
```

- `subject_prefix` has no trailing `*`, so despite its name it is an exact, case-sensitive match on `sub`. A subject such as `repo:acme-corp/deployer-test` no longer passes.
- `audience` requires `aud` to contain that exact string. The job's `aud` is an array, and any one element matching exactly satisfies the check.
- `claims` pairs a top-level claim name with one required exact string value.

**When CEL returns.** `claims` cannot handle nested, numeric, boolean, list or map claims, which need a `condition`. Allowing either of two branches is also a case for CEL, written as `claims.ref in ["refs/heads/main", "refs/heads/release"]` alongside the static matchers for `sub` and `aud`.